iCapital, a partner whose connector works with the Claude for Financial Advisors plugin, said in Anthropic's announcement that advisors need easier ways to navigate complexity as private markets become a larger part of client portfolios. It described itself as combining a comprehensive marketplace with the data and infrastructure to manage specialized investments. Connecting that data through Claude, iCapital said, helps turn investment intelligence into actionable insights.